**Q: Six of us each have our own Max subscription. I'd like single sign-on, one place to manage Claude Code settings, and some view of usage. What do we need?**

You need a Team or Enterprise plan. Among the Claude subscription plans, these three Claude Code capabilities are available on Team and Enterprise and missing from Pro, Max, and Ultra:

- the analytics dashboard and contribution metrics, for usage visibility
- server-managed settings, an organization-level control
- SSO (single sign-on)

Team covers your whole list, and upgrading everyone to Ultra would add none of it. Two limits to know: server-managed settings configured in a claude.ai Team or Enterprise organization don't reach sessions that authenticate with an Anthropic Console API key, and the Enterprise Analytics API, unlike the dashboard, is available only on Enterprise.